One create call is enough to change two things about an agent for a single Claude Managed Agents (beta) session: drop its system prompt and move it to `claude-sonnet-5-6`. With the Python SDK, both changes sit beside the agent's ID in the dictionary passed as `agent`, and fields left out are inherited.

```python
overrides = {
    "type": "agent_with_overrides",
    "id": agent.id,
    "model": {"id": "claude-sonnet-5-6"},
    "system": None,
}
trial = client.beta.sessions.create(
    agent=overrides,
    environment_id=environment.id,
)
```

The prompt is removed by `"system": None`, and the model is replaced by the `"model"` object.